**Q: I'm an admin. Lots of our developers installed a Claude Code plugin on their own, and we now keep a vetted copy in our own marketplace. How do I move everyone over without making them set it up again?**

Use `pluginRedirects`, a managed setting added in Claude Code 2.1.352. It lets an organization move users from a plugin to a vetted copy in a marketplace that the organization manages. Two things carry over in the move: the plugin's enabled state and its non-secret options. So a developer who had the plugin turned on keeps it on, and ordinary option values are kept. The carry-over is stated for non-secret options only, so don't count on it for secret values.